`public_url` is a setting in `gateway.yaml`, the config file read by the Claude Gateway Terraform (Cloud Run) example in anthropics/claude-code. For the first `terraform apply`, the user leaves it at its placeholder value. Afterward it is set to one of two things: the `run.app` URL, which Terraform reports as the `service_url` output, or the hostname of the user's load balancer. The user then applies again with the new value in place.